Lucia tests the unlink feature of her wedding-planning assistant by pasting credentials onto the end of the URL, and gets HTTP 400. The Claude Platform OAuth (beta) revocation endpoint answers most refusals with that status and a JSON body of `error` and `error_description`. Hers says `invalid_request`, because a credential was in the query string. Everything goes in the body:

```bash
curl https://auth.claude.com/v1/oauth/revoke \
  -d client_id="$CLIENT_ID" \
  -d client_secret="$CLIENT_SECRET" \
  -d connection_id=ocon_01HV9Z
```

This form suits a confidential client that uses a client secret in place of a client assertion. `invalid_request` also appears when an ID is malformed, or when none or more than one of `token`, `connection_id`, and `user_profile_id` is sent. It appears as well when a user profile has too many connections for one request. Some might have ended, so end the rest with each `connection_id`.